`multiagent_20261001` is a type for the `multiagent` field of an agent in Claude Managed Agents (beta). It comes with three settings enabled by default. `workflows` turns on dynamic workflows, so the agent can start workflow runs. `subagents` turns on delegation to other agents within the session. `subagents.inline_agents` lets the agent delegate to agents that it defines itself. Each of the three can be switched off by setting it to `{"type": "disabled"}`.